**Q: If I flip the shadow IT switch in our Enterprise settings, are personal accounts locked out of Claude Desktop on work laptops for good?**

No, the block isn't permanent. On the Enterprise plan, owners can turn on "Limit Claude Desktop to allowed organizations (shadow IT)" under "Security" in Organization settings > Organization and access (beta, Claude Desktop 4.29.0 or later). After a member signs in to your organization in Claude Desktop on a computer, the app there blocks personal accounts and other organizations you haven't allowed, starting the next time it opens.

The block ends if a member doesn't use your organization on that computer for 30 days, and anyone using the computer can remove it. To block those accounts before anyone signs in, set `forceLoginOrgUUID` through MDM.